News, call transcripts, two kinds of market report and the help center each have an analysis tool that PitchBook clients can reach in Claude. The report tools are `pitchbook_get_private_market_reports_analysis` and `pitchbook_get_public_market_reports_analysis`. The remaining three are `pitchbook_get_news_analysis`, `pitchbook_get_call_transcripts_analysis` and `pitchbook_get_help_center_analysis`. Together they form the five analysis tools of PitchBook Premium, a listing in the Claude marketplace.